What didn't work at first, what came as a surprise, and which design decisions mattered most are questions that two companies building on Claude answer in an Anthropic webinar. Solve Intelligence and Blitzy also give their view of what makes the model capable for their particular use cases, and they describe the challenges they navigated. Their accounts are in "Building Products on Claude Opus 4.7," which is available on demand.